A request for tests can point at a specific file and also at a specific scenario whose edge cases need covering. The phrasing "write tests for [file] that cover the edge cases around [scenario]" does both, once the brackets are replaced with an actual file and an actual situation. Anthropic suggests this wording in the Claude Code communications kit as the way to have Claude Code, its AI coding agent, write tests.